**Stored outputs that are missing their first words**

A logging job saves each Claude Messages API reply and finds entries such as `C` where `The answer is (C` was expected. The absent words are the ones the application supplied itself, as a closing `assistant` message that dictated how the reply opens. This technique is called a prefill, and Claude returns only what comes after it. The fix is concatenation, shown here in Python:

```python
prefill = "The answer is ("
text = "C"  # the response's text value
full_output = prefill + text
```

Prefilling is available solely on Claude 4.5 and earlier models that the platform in use hasn't retired.